**How many tools does the Wispr Flow integration give Claude, and what areas do they touch?**

There are 16 tools on the Wispr Flow listing in the Claude marketplace. Sorted by name, they fall into five areas: six for meetings, four for tasks, three for calendar events and links, two for scratchpad notes and one for account information. That last one is `get_account_info`. Examples from the other groups are `search_meetings`, `add_task`, `get_calendar_event` and `search_scratchpad_notes`.